**Keeping the cache through long pauses**

Developers on Rosa's firmware team often wait twenty minutes for hardware tests between Claude Code prompts, longer than the default five-minute prompt cache TTL (the cache's lifetime).

Through their Claude apps gateway, Rosa can request the one-hour TTL. She adds these keys to a policy's existing `code`, `cli`, or `settings` block and restarts the gateway:

```yaml
managed:
  policies:
    - match: {}
      cli:
        promptCacheTtl: 1h
        subagentPromptCacheTtl: 1h
```

`promptCacheTtl` covers the main conversation. The optional `subagentPromptCacheTtl` covers subagents, workflows, and background requests. Both need Claude Code v2.1.242 or later on the gateway server and on clients.

Rosa should set them only if her upstreams offer the one-hour TTL for every model the gateway serves. If an upstream rejects the TTL, the request fails, and neither the gateway nor Claude Code retries with five minutes. One-hour writes also cost more.